Cafeteria collects answers from young consumers, a group it refers to as Gen Next. The method is short question sessions, and those sessions take place in the Cafeteria app. The answers gathered this way are the responses that brand and research teams with a Cafeteria account can query from Claude through the Cafeteria connector, within the data their organization has access to.